Financing activities in the initiating-coverage skill's cash flow statement template, from Task 2 of that skill in Anthropic's financial-services repository, take five rows: debt issuance, debt repayment, equity issuance, dividends paid and other financing. A Cash from Financing line follows them. The statement then ends with three lines in order, which are net change in cash, beginning cash and ending cash.